# Division of state on a resumable message thread

A message thread on the Claude API and the application that uses it each hold part of a paused turn. Under Resumable Messages (beta), the thread stores the complete blocks, and the application keeps the resumption token that continues the turn.

This split explains why the resuming request is so small. It points at the latest paused response through `previous_message_id`, supplies the token, sends an empty `messages` array, and omits `system` and `tools`. `model` and `max_tokens` are still present:

```json
{
  "model": "claude-opus-5-6",
  "max_tokens": 32768,
  "messages": [],
  "thread": { "type": "continue", "previous_message_id": "msg_01XFDUDYJgAACzvnptvVoYEL" },
  "resumption": { "type": "enabled", "token": "Er0BCkYIBxgC..." }
}
```

The two halves don't last equally long. Server storage for a thread expires long before the token, so an application should maintain its own record of the conversation and of the complete blocks.

That record has one easily missed entry. When a turn ends with no complete block and isn't resumed, its `assistant` message remains in the record with empty `content`.

The record is what allows recovery after a continue request fails with an `error_code` starting with `thread_`. Following the thread error table, the application may resume with the full conversation, in a new thread or with no `thread` field. This larger request restores what the small one left out: `system`, `tools`, the earlier turns and the complete blocks, along with the same token and the same beta headers (`message-threads-2026-08-12` and `resumption-2026-10-08` on a thread). The restriction on fields that can change while resuming holds in a new thread too.